An electrical engineering professor hears from a chemist down the hall that her lab got free AI seats, and he wants the same deal for his students. Engineering is an eligible field, so he expects no obstacle.

There was a catch. Anthropic's page for the Claude Team plan for scientists, a discounted plan for academic and nonprofit research groups, carried a note that promotional pricing had reached capacity for labs in certain fields:

- Computer Science
- AI/ML
- Data Science and Informatics
- Software, Computer and Electrical Engineering

His lab falls in the last group. The promotional price has limited availability and is not guaranteed, so belonging to an eligible field did not mean a promotional place was open. Anthropic encouraged labs in the listed fields to check back soon, as it continues to update the program.